# How to report browser state from a custom driver

With the beta browser toolset in Anthropic's Python and TypeScript SDKs, your driver (the class that operates the browser for Claude) describes the browser through `_browser_state` in Python or `browserState` in TypeScript. The SDK asks for this report after every call that returns a result, and refused and failed calls count too.

**Step 1: list every open tab.** If at least one tab is open, mark exactly one as active. Any member (a browser operation Claude can call) that accepts a `tab_id` has to operate on the tab with that ID.

**Step 2: collect what changed since the previous report.** Four kinds of change go in `state_changes`: tabs that opened, download events, navigations blocked by your driver's request hook, and native dialogs your driver dismissed.

**Step 3: use the right entry for refusals and dialogs.** Add one entry per blocked navigation and one per dismissed dialog.

| Event | Python | TypeScript |
| --- | --- | --- |
| Blocked navigation | `anthropic.tools.browser.BetaNavigationRefused()` | `{ type: "navigation_refused" }` |
| Dismissed dialog | `anthropic.tools.browser.BetaDialogDismissed(kind=..., message=...)` | `{ type: "dialog_dismissed", kind, message }` |

**Step 4: know how these two reach Claude.** The API does not define them as state changes, so the SDK turns them into text placed outside the `browser_state` block. All refused navigations share one line, and that line names no URL. Dismissed dialogs get a line each for the first three, and any beyond those are summarized as a count. A report with four refusals and five dialogs therefore produces one refusal line, three dialog lines and a count of two.